**Autocomplete keeps offering me names that start with `BetaManagedAgents`. What are those, and do they mean the same thing in every language?**

`BetaManagedAgents*` is the prefix that marks Claude Managed Agents types in several Anthropic SDKs, where Managed Agents support is beta. What you find under the prefix varies with the language:

- In the Go SDK it marks event types.
- In the PHP SDK it marks params.
- In the C# and Rust SDKs it marks types.
- The Java SDK uses the prefix as well, and it has Managed Agents classes and builders.

When a class or field you need is unclear, searching your language's SDK repository for `BetaManagedAgents` is a way to locate these definitions.